**Q: I keep my books in Xero. I gather Anthropic's Small Business plugin is supposed to be neutral about vendors rather than QuickBooks-first. Have I got that right?**

Yes. The gotchas file of the plugin's onboarding skill, smb-onboard, states that the plugin is neutral and points to a rule kept in shared/connector-neutrality.md. The file names two ways a vendor recommendation goes wrong. An owner on Xero who is told to "connect QuickBooks first" hears that their tool is second-class. An owner with no bookkeeping tool who is told to get a specific one hears an ad. The file calls both wrong, and it lists "Let's connect QuickBooks first — that lets me pull your cash position anytime" as the bad example to avoid.